The mock-up for a sports club's admin app shows four buttons beside each connector that staff have asked for in Claude Enterprise: accept, decline, block, unblock. The backend currently holds a single credential, the Compliance Access Key that fills the list.

That key can't power any of the four buttons. In the Admin API's Connectors API, a Compliance Access Key with `read:compliance_org_data` can call the read endpoints while the Compliance API is on. It can't approve or deny a request, and it can't set or remove a block, which is what bars a connector from requests. Those writes need an Enterprise Admin API key with the write scope for connector requests, so the backend needs that key before the buttons can work.

The Connectors API is in beta for Claude Enterprise organizations, needs `anthropic-beta: ce-connectors-2026-09-16`, and isn't available where HIPAA readiness is enabled.